Measurable gains with no engineering work came with each Claude model upgrade at one AI spreadsheet product, as reported in Anthropic's case study on its use of Opus 4.6. The product's lead, Nico Christie, treats that pattern as shaping the team's roadmap, since what it can offer users grows as Claude's capabilities improve. The product is Shortcut, built by Fundamental Research Labs.